Testing a prompt for Claude requires inputs to pass into it, since performance can only be observed once the prompt has something to work on. For a prompt that helps users write AWS code, those inputs are descriptions of tasks that Claude should accomplish. The set of inputs gathered for this purpose is called the evaluation dataset, which is the term used in the prompt evaluation lessons of Claude Academy's "Claude with Google Cloud's Vertex AI" course.